**Comparing the Three Commands of the Turf Plugin**

Turf, an infrastructure-as-code plugin for Claude Code, comes with three commands. All three share one condition: each runs only when the user types it. They differ in what they do.

| Command | Purpose | Runs when |
|---|---|---|
| `/turf:up` | Deploys or updates the infrastructure in a configuration directory with Turf | The user types `/turf:up` |
| `/turf:destroy` | Tears down all infrastructure that a configuration directory manages, with Turf | The user types `/turf:destroy` |
| `/turf:guide` | Gives a hands-on walkthrough of Turf on real examples, one use case at a time | The user types `/turf:guide` |

Two of the commands work on a configuration directory, the folder that holds the configuration describing some infrastructure, and they move in opposite directions. The `/turf:up` command covers both deploying and updating, so a single command serves either need. Its counterpart, `/turf:destroy`, is total in scope, because it removes all of the infrastructure that the directory manages.

The third command has a teaching purpose. Someone who types `/turf:guide` is taken through Turf by way of real examples, and the walkthrough handles a single use case before moving to another.